# Design note: recipe tagging shared by a C# worker and a PHP site

## Goal

A recipe platform tags submissions in two places: a C# background worker and a PHP admin page. Both call `claude-opus-5-6` with structured outputs, the Claude API feature that returns JSON following a schema, and both define that schema as a type in their own language.

## C# worker

The worker declares a plain record with no base type. A class would also work. It names the type in the generic `Create<T>()` overload, and the SDK derives a JSON schema, transforms it, and parses every text block back into the type.

```csharp
var client = new AnthropicClient();

var response = await client.Messages.Create<RecipeTag>(new MessageCreateParams
{
    Model = Model.ClaudeOpus5_6,
    MaxTokens = 1024,
    Messages = [new UserMessageParam { Content = "Tag this recipe: lentil dal with rice." }],
});

if (response.Content.Select(block => block.Parsed()).OfType<RecipeTag>().FirstOrDefault() is { } tag)
{
    Console.WriteLine(tag);
}

public record RecipeTag
{
    public string Cuisine { get; set; } = "";
    public bool Vegetarian { get; set; }
}
```

## PHP admin page

PHP needs more than a plain class: it must implement `StructuredOutputModel` and use `StructuredOutputModelTrait`. The schema is built from the PHP 8 property types and then transformed.

```php
use Anthropic\Lib\Concerns\StructuredOutputModelTrait;
use Anthropic\Lib\Contracts\StructuredOutputModel;

class RecipeTag implements StructuredOutputModel
{
    use StructuredOutputModelTrait;

    public string $cuisine;
    public bool $vegetarian;
}

$client = new Client();

$message = $client->messages->create(
    maxTokens: 1024,
    messages: [['role' => 'user', 'content' => 'Tag this recipe: lentil dal with rice.']],
    model: 'claude-opus-5-6',
    outputConfig: ['format' => RecipeTag::class],
);

$tag = $message->parsedOutput();
if ($tag instanceof RecipeTag) {
    var_dump($tag);
}
```

## Reading results

Each side guards access to the result. In C#, `Parsed()` is called on the content blocks, and the first `RecipeTag` found is used. In PHP, `parsedOutput()` lives on the message and gives `null` or an error array when parsing fails, so fields are touched only inside the `instanceof` branch.